**Pre-adoption checklist for Claude Fable 5.2**

Work through these items before sending production traffic to Claude Fable 5.2, whose Claude API model ID is `claude-fable-5-2`.

1. **Confirm the data retention arrangement.** Claude Fable 5.2 requires that data be retained for 30 days. Find out whether the organization is on legacy zero data retention, known as Legacy ZDR. If it is, the model is not available unless Anthropic has expressly authorized it. Settle this item first, because it decides whether the rest of the list applies.

2. **Read the system card.** This document reports Anthropic's safety evaluations and deployment decisions. A single card covers both Claude Fable 5.2 and Claude Mythos 5.2, the model that offers the same capabilities only to organizations verified through Anthropic's verification programs.

3. **Search request-building code for sampling parameters.** Look for `temperature`, `top_p` and `top_k`, including in shared defaults and wrapper functions. Remove all three from Claude Fable 5.2 requests. Some values of these parameters come back as a 400 error.

4. **Decide where limits come from.** Claude Fable 5.2 offers a context window of 1M tokens and up to 128K output tokens on the synchronous Messages API. Code that needs limits or capabilities can query them programmatically through the Models API.

5. **Record the outcome.** Note the retention status, the removed parameters and the limit lookup in the launch ticket so that a reviewer can verify each one.